A product that runs on `claude-sonnet-4-6` or `claude-haiku-4-5-20251001` is on a supported model for keeping eligible customers' safety data in a bucket that you or they hold. The same is true of four version 4 Opus models, namely `claude-opus-4-8`, `claude-opus-4-7`, `claude-opus-4-6` and `claude-opus-4-5-20251101`. Two of the six IDs end in a date, the Haiku one and the Opus 4.5 one. These are the version 4 models supported for offering Enterprise Frontier Safeguards (EFS) to customers, in beta.